**Why an EFS role has access that Anthropic wasn't yet using**

A reviewer of the Terraform file for a customer-held Amazon S3 bucket in Claude Platform's Enterprise Frontier Safeguards (EFS) will find comments marking calls as not made at the time of writing. Granting them in advance spares an update if Anthropic uses them later. One policy has five such statements: reading inventory `manifest.json` and `manifest.checksum` objects, listing `inventory/` and `safeguards-data/inventory/`, `s3:GetBucketTagging`, `s3:GetIntelligentTieringConfiguration`, and `kms:DescribeKey`. That policy is `anthropic-verify`, which belongs to the verify role.

```hcl
{
  Sid      = "DescribeBucketKey"
  Effect   = "Allow"
  Action   = "kms:DescribeKey"
  Resource = aws_kms_key.retention.arn
},
```